Good news and bad news reach a theater box-office team. An audit of Claude's link to the seating server finds nothing unexplained, yet every call fails because the team's own certificate authority (CA) shows as revoked. A connection credential was also pasted into a group chat.

This is the second outcome of a Claude Enterprise MCP tunnel check, and it applies only when no certificate or token on the tunnel is unknown. Waiting won't help, because calls keep failing until the CA is replaced.

The order is fixed. Since a connect token leaked, the Owner first has new connect tokens deployed. After that, the Owner asks the engineer who runs the tunnel stack to follow the "If the CA was revoked" steps. Had no connect token leaked, the engineer could go directly to those steps.